**How to store a Slack MCP OAuth credential in a Managed Agents vault with Java**

This procedure uses the beta Managed Agents API in the Anthropic Java SDK. It assumes a `client` and an existing `vault`, the object that stores MCP server credentials for sessions to use.

1. Import the three classes for creating a credential from `com.anthropic.models.beta.vaults.credentials`, plus `java.time.OffsetDateTime`.
2. Build the refresh settings with `BetaManagedAgentsMcpOAuthRefreshParams`. Supply the token endpoint, client ID, scope and refresh token, and give the client secret to `clientSecretPostTokenEndpointAuth`. If you need more than one scope, join them with spaces in a single string.
3. Describe the credential with `BetaManagedAgentsMcpOAuthCreateParams`, setting `mcpServerUrl`, `accessToken`, `expiresAt` and `refresh`. The expiry is an `OffsetDateTime`, so parse the timestamp first.
4. Hand that object to `.auth(...)` on `CredentialCreateParams`, add a display name, and call `credentials().create` with the vault's ID ahead of the params.

```java
import com.anthropic.models.beta.vaults.credentials.BetaManagedAgentsMcpOAuthCreateParams;
import com.anthropic.models.beta.vaults.credentials.BetaManagedAgentsMcpOAuthRefreshParams;
import com.anthropic.models.beta.vaults.credentials.CredentialCreateParams;
import java.time.OffsetDateTime;

var refresh = BetaManagedAgentsMcpOAuthRefreshParams.builder()
    .tokenEndpoint("https://slack.com/api/oauth.v2.access")
    .clientId("1234567890.0987654321")
    .scope("channels:read chat:write")
    .refreshToken("xoxe-1-...")
    .clientSecretPostTokenEndpointAuth("abc123...")
    .build();

var credential = client.beta().vaults().credentials().create(vault.id(),
    CredentialCreateParams.builder()
        .displayName("Alice's Slack")
        .auth(BetaManagedAgentsMcpOAuthCreateParams.builder()
            .mcpServerUrl("https://mcp.slack.com/mcp")
            .accessToken("xoxp-...")
            .expiresAt(OffsetDateTime.parse("2026-04-15T00:00:00Z"))
            .refresh(refresh)
            .build())
        .build());
```

Two URLs appear here with different jobs. `mcpServerUrl` names the MCP server that the credential is for, while `tokenEndpoint` belongs to the OAuth refresh settings. Keep `credential.id()` if you plan to rotate the tokens later, since the update call takes it.